# Worked Example: From First Launch to a Traced Login Flow in Claude Code

A developer joins a team and is assigned a change to the login feature of a repository she has never opened. She uses Claude Code in two stages, first to understand the project as a whole and then to locate the code behind the feature.

**Stage one: orientation.** In a terminal she runs `cd /path/to/project`, with her repository's root in place of the placeholder, and then runs `claude`. Her opening prompt is "give me an overview of this codebase". She follows it with "explain the main architecture patterns used here" and "what are the key data models?", and because her task concerns login, she also asks "how is authentication handled?"

**Stage two: locating the feature.** Finding code for a particular feature in Claude Code moves from files, to relationships, to execution order. She starts with the files:

```text
find the files that handle user authentication
```

With that list in hand, she asks how the components interact:

```text
how do these authentication files work together?
```

Her last prompt asks for the path that execution takes:

```text
trace the login process from front-end to database
```

Each request names exactly what she is looking for. Where the project has its own word for a concept, she uses that word, since specific requests phrased in the project's domain language help Claude Code find the right code.

**Setup that helps with the search.** She also installs a code intelligence plugin for the programming language that the repository uses. The plugin gives Claude precise "go to definition" and "find references" navigation, which supports the work of finding relevant code.